**Claude vision request limits and file types at a glance**

Request limits for Claude vision cap an API request at 600 images, or at 100 when the model has a 200k-token context window; claude.ai permits 20 per turn. Past 20 images in one API request, a lower dimension limit applies to every image in it. Accepted file types are JPEG, PNG, GIF and WebP. Size is limited twice: per image (10 MB base64-encoded on the Claude API, 5 MB on Amazon Bedrock) and per request (128 MB on the first-party Claude API).